The single agent loop kit, Anthropic's starter for consolidating subagents into one agent loop, gives an ownership recommendation for the period after migration. One small team should own the system prompt and the shared eval. Each domain team should own its own skills. The kit presents this division as the way to keep the consolidated agent healthy once its Measure, Combine and Fold stages are done.